A growth analyst at a small subscription company asks an engineer every Monday how many people signed up the previous week. The engineer writes the same kind of query by hand each time and would like a script that takes the question in plain English.

The Claude Agent SDK can do this with DBHub (npm package `@bytebase/dbhub`), a server for the Model Context Protocol (MCP), the open standard that connects agents to external tools and data. With DBHub connected to a Postgres database, the script sends a prompt such as "How many users signed up last week? Break it down by day." The agent automatically discovers the database schema, writes the SQL query and returns the results.

DBHub's `execute_sql` tool also runs writes unless it is restricted, so the engineer sets `readonly = true` in DBHub's configuration file first.